Before writing any code for a radio station's playlist bot, a Python developer lists the plumbing ahead: read Claude's click and typing requests, execute them on the desktop, and send results back. They would prefer a ready starting point.

For the computer use tool's `computer_toolset_20260801` version, Anthropic's Python and TypeScript SDKs include a computer toolset class. The class is in beta. Developers who don't intend to handle the tool calls themselves are advised to begin with that class or with a partner's integration.

The alternative is working directly with the Messages API: declare `{"type": "computer_toolset_20260801"}` in `tools`, run each `tool_use` block in order, and return a matching `tool_result` for each. That direct request needs no beta header. The beta label belongs to the SDK class, so the developer should weigh it when choosing between the two routes for the playlist bot.